**Handing over an eval in the `/claude-api build-eval` workflow**

The `/claude-api build-eval` workflow of the claude-api skill builds an eval for a Claude-powered application: a set of inputs, a way to run the app on each one, and a way to grade the outputs. By the handover step, the user holds four things. They have reviewed the input set, validated the grading method, received a runnable script, and obtained a baseline number.

The baseline is the score from a full run against the model the user cares about. The workflow has Claude produce it proactively, without waiting for a request. An earlier pilot run counts as the baseline only if it already covered every case; otherwise the full set is run now.

Next comes the report, which Node builds from the flow directory:

```bash
R="<base directory>/shared/evals/report"
B="$R/build-report.mjs"; [ -f "$B" ] || B="$R/build-report-lite.mjs"
node "$B" .claude/hillclimb/<flow>/
```

Here `<base directory>` stands for the "Base directory for this skill" displayed when the skill loads. The second line prefers the full builder and falls back to the lite builder if the full one is absent.

What the user receives is `.claude/hillclimb/<flow>/report.html`. Per-case detail lives in that viewer, so the handover message points there rather than at `results.jsonl`, which is raw JSON and an implementation detail.

The baseline may be the only variant on disk at this point. In that case the report renders as a pure eval viewer, with a per-case table and click-through transcripts. A report from the lite builder offers links to trace files in place of those transcripts.